**A forecast of better modernization outcomes from two evolving layers**

Continued improvement in "the quality and scale of modernization outcomes" is what one Claude Code customer expects as two things evolve together: a model that gets more capable and a harness that becomes more sophisticated. Here the harness means the orchestration layer that connects legacy analysis, business logic extraction, code generation, testing, verification and quality management. The team behind it sees the two layers as compounding. This forecast, reported in an Anthropic case study, was made by Hyosup Bae, LG CNS's Director and Head of Build Center.